**Starting a run with nothing defined yet**

A museum's only programmer, prototyping a tool that drafts audio-guide scripts, plans to open a run straight away and describe the assistant later. Claude Managed Agents requires the opposite order. A session needs an agent that already exists, so `agents.create()` always comes first.

```python
agent = client.beta.agents.create(
    name="Audio Guide Writer",
    model="claude-opus-5-6",
    system="You draft museum audio-guide scripts.",
)

session = client.beta.sessions.create(
    agent=agent.id,
    environment_id=environment.id,
)
```

Here `client` is an `anthropic.Anthropic()` instance and `environment` was made earlier with `client.beta.environments.create`. In the Python SDK, the session's `agent` parameter accepts the bare ID, as above, or a dictionary that also names the agent's version:

```python
agent={"type": "agent", "id": agent.id, "version": agent.version}
```

Once the prototype goes to production, the agent is created a single time during setup and its ID is stored for later sessions.